**I always thought increasing the budget restarts the session. Are there cases where it doesn't?**

Yes. A Claude Managed Agents session (beta) can report `budget_reached` when nothing paused at the budget is still waiting: no dynamic workflow run, no thread, and no unread ending notice (the notice the agent reads when a run ends). In that state, raising or removing the budget starts nothing. The session simply sends a new `session.status_idle`, this time without `budget_reached`.

One detail catches people: an ending notice held by your own interrupt doesn't count as waiting. After an interrupt the agent's turn on that notice might not come, so send a `user.message` or read the run's `result` yourself.